Group direct messages become resources of the Claude Tag API (beta, Claude Enterprise organizations only) when Claude is used in them. That use sets one up the way a channel is set up: it gets an ID, appears in lists, and can be read. Its Slack ID has the same form as a channel's, and no field identifies it as a group direct message. The indicator is the error message that comes back when the API rejects a change to it.